`mail.host`, with the environment variable `CMA_MAIL__HOST`, tells a self-hosted Claude Managed Agents server which SMTP server to use for risk detection alerts. The value is a hostname or an IP address, and it carries no port. The certificate that the SMTP server presents must match this value.

```yaml
mail:
  host: smtp.example.com
  from: cma-server@example.com
  recipients:
    - alerts@example.com
```